City council meeting packets are long, and a civic alerts app needs only the items about road closures. Its developer sees token use climb each time a whole packet lands in the model's context.

Dynamic filtering in Claude's web fetch tool addresses this. Claude writes and runs code that filters the fetched webpage or PDF before it is loaded into context, so only the relevant parts remain. It comes with `web_fetch_20260209` or any later version, and it is available with Claude 4.6 and later models and Claude Mythos Preview.

```python
import anthropic

client = anthropic.Anthropic()

response = client.messages.create(
    model="claude-opus-5-6",
    max_tokens=4096,
    messages=[{"role": "user", "content": "List the road closures in https://example.com/council-packet"}],
    tools=[{"type": "web_fetch_20260318", "name": "web_fetch"}],
)
```

This Python SDK call uses the Messages API. On Microsoft Foundry, deployments hosted on Azure support only `web_fetch_20250910`, which has no dynamic filtering.